**Integration Modernization: From File Transfer to Managed APIs**

Anthropic's Code Modernization Playbook treats integration, the way a system exchanges data with other systems and partners, as one of four use cases for agentic coding tools such as Claude Code. It starts from the claim that legacy integration patterns create significant maintenance burdens, and it names two causes. Point-to-point integrations, in which each pair of systems is wired together directly, evolve into complex webs of dependencies. File transfer protocols struggle to meet real-time requirements.

The remedy the playbook describes is consolidation. Modern integration architectures gather these direct links and file exchanges into managed API gateways, which provide three things centrally: security, monitoring and version management.

A sample scenario makes the idea concrete. In it, a logistics company used Claude Code to transform an FTP-based partner integration system into a modern REST API platform, replacing a system written in Bash with an API design written in TypeScript. The team worked through prompts like this one:

"Convert this FTP-based file exchange protocol to a REST API design that supports real-time updates"

The playbook credits the transformation with three results. Structured validation reduced integration errors. Real-time tracking over WebSocket connections took the place of FTP delays. A CSV batch upload endpoint maintained backward compatibility with the legacy file format.